Priya coordinates purchasing at a mid-sized catering company. Supplier contracts, service agreements and internal approvals pile up on her desk, and she loses hours hopping from one application to another to nudge people who haven't signed. She wonders whether any Claude add-on is meant for paperwork like hers.

The SignNow listing on the Claude marketplace addresses exactly those document types: contracts, agreements and approvals. Its claim is that documents get signed faster without switching between tools, and the reason it gives is that Claude performs the SignNow actions itself. In the listing's words, "Claude handles the SignNow actions so you can focus on your work instead of chasing signatures." The speed benefit is SignNow's own claim. In practice, Priya would add the plugin to Claude and describe each signing task in conversation, and the SignNow MCP server would connect Claude to her SignNow account.